**Who creates the token my iOS app uses to join a Zoom Video SDK session?**

Your backend does. The Video SDK iOS reference in the partner-built Zoom plugin for Claude, part of Anthropic's knowledge-work-plugins repository, places `VIDEO_SDK_TOKEN` under "Runtime-only values" and says it "is generated backend-side and sent to app for join." Two required variables in the same reference support that flow. `ZOOM_VIDEO_SDK_SECRET`, needed on the server only, is used for JWT (JSON Web Token) signing of the token, and `VIDEO_SDK_TOKEN_ENDPOINT` names the endpoint that the iOS app uses to fetch it.